The `-output` flag is not available in every SPIRE version of `spire-agent api fetch jwt`. Where it is missing, the command prints a labeled block, and an `awk` filter picks out the line holding the JWT-SVID, the signed token used for Claude API federation:

```bash
spire-agent api fetch jwt \
  -audience https://api.anthropic.com \
  -socketPath /run/spire/sockets/agent.sock \
 | awk '/^[[:space:]]*eyJ/{print $1; exit}'
```

The result is the token itself, ready to be decoded so its claims can be compared with your federation rule.